The `customer-inquiry-intake` skill of the Claude for Manufacturing plugin handles customers who never answer the questions drafted about their RFQ (request for quotation). Once a configurable interval passes with no reply, it surfaces the inquiry as stale and attaches the provisional bid/no-bid recommendation and the questions still open. The estimator can then either quote the job with exclusions or drop it deliberately. One exception applies: an inquiry that has already been declined is never surfaced as stale.